A Common Room workflow often puts the same contact into a sales sequence and also creates a CRM record for it. When Claude builds a team report, it keeps those two figures apart and never sums them. If the manager has not asked for a different view, the send figure Claude gives is the sequence one. Both instructions come from the manager-report skill of the partner-built Common Room plugin in anthropics/knowledge-work-plugins.